A founder building a contract-summarizing tool for small law offices wants each office's own organization to pay for the Claude usage it generates. She plans to promise clients that the billing integration will work the same way for the next three years.

The feature that fits is a Linked billing app, which customers link their organizations to so that Anthropic charges those organizations for the requests the app bills to them. Her promise needs rethinking, though. Linked billing apps belong to Claude Platform OAuth, a Beta Service. That means prerelease software, provided under her agreement with Anthropic, such as the Commercial Terms of Service, and the Service Specific Terms. Endpoints, parameters and behavior can change during the beta, and the service might not be suitable for production use. She should plan engineering time for changes and avoid guaranteeing fixed behavior to the law offices.